OpenLens, a Claude marketplace plugin that measures brand visibility in AI-generated answers, includes tools for runs, audits, and schedules. Its run tools are `get_run_status`, `cancel_run`, `get_readiness_run`, and `get_ai_index_coverage_run`. Content audits have `get_content_audit_status` and `get_content_audit_results`, and scheduling has `get_schedule`. The tool list also contains `docs_search`.